**The MCP Inspector pops open a browser tab every time. Can I stop that?**

*It's getting annoying: I restart the web UI a lot while debugging and end up with a pile of tabs. Also, why does the link it prints have a long string in it?*

Set the environment variable `MCP_AUTO_OPEN_ENABLED=false` and the browser will stay closed. By default, launching the MCP Inspector's Web client with `npx @modelcontextprotocol/inspector` prints a URL and opens it for you. The extra string in that URL is an API token that belongs to that particular launch. With automatic opening turned off, use the URL from the current run's output.

```bash
MCP_AUTO_OPEN_ENABLED=false npx @modelcontextprotocol/inspector
```